Shop by Razorpay is a listing on the Claude marketplace, published at claude.com/marketplace/plugins/razorpay-ace. A user adds it through the "Add to Claude" link on that page. Its stated purpose reads: "Enable Agentic Commerce across Diverse Set of Merchants in India from Product Discovery to Payments." Agentic commerce here means shopping carried out through an AI agent, and the scope Razorpay gives it runs from finding a product to paying for it.